Analysts at a shipping company ask Claude about port delays in a web dashboard, and they like to watch its thinking and tool calls next to the answer. The developer has invented a line-based protocol with prefixes such as `T:` and `CALL:`, plus a parser that breaks whenever a chunk splits a line.

That home-made format can be deleted. The Claude TypeScript SDK has a matched pair for server-to-browser relay:

```typescript
// server, where stream comes from client.messages.stream(...)
return new Response(stream.toReadableStream());

// browser
import { MessageStream } from "@anthropic-ai/sdk/lib/MessageStream";
const relayed = MessageStream.fromReadableStream(res.body!);
```

The pair filters nothing. Text, thinking and tool calls all reach the browser, which suits this dashboard. A product whose users shouldn't see thinking or tool calls should send only the text. With `claude-opus-5-6`, thinking text is empty by default, so the dashboard's request also sets `thinking: { type: "adaptive", display: "summarized" }`.